With two Xcode versions on one Mac, you may want Claude Code Desktop's iOS Simulator pane (the public beta view of your app running in a simulator) to use the other one. Switching takes two steps. First, run a command in Terminal with the path of the install you want, for example:

```bash
sudo xcode-select -s /Applications/Xcode-26.4.app
```

Second, quit Claude Desktop and open it again so the change reaches the pane. This works because the pane uses the install that `xcode-select` currently points at.